The staffing plan for a shipyard's internal welding-procedure assistant has a blank row labeled "reviewing flagged cases." The project lead left it empty, assuming Anthropic's own staff would handle that work after the workspace moves to Enterprise Frontier Safeguards (EFS), a beta offering on Claude Platform.

That row needs a name. Anthropic Human Review is always off under EFS, and the Claude Console turns it off for the workspace when an Organization Admin saves the EFS selection on the Data retention page. From then on, the shipyard is responsible for reviewing any Safety Cases, the cases that Anthropic sends to the organization for review.

The lead should pick the reviewers and give them a way to receive the cases: either a bucket selected under **Safety Case and Transcript storage**, or organization access to the Safety Cases API.